Credentials that succeed in the terminal yet fail inside the editor suggest an environment gap: the variables exported in your shell probably never reached the IDE process. With Claude Code running through Amazon Bedrock, Google Cloud's Agent Platform or Microsoft Foundry, start the IDE from a terminal that already exports the provider variables, or else enter those variables in the settings of the IDE itself. This advice covers both the VS Code extension and the JetBrains extension for Claude Code.